With a fresh `ca.crt` and `ca.key` in hand and already added to the tunnel by an Owner, a ski resort's platform engineer needs her clusters to start using them. Her Claude Enterprise MCP tunnel runs on Helm with a certificate authority (CA) she supplies. In each cluster, from the directory holding both files, she creates a Secret under a name not used before (here `tunnel-ca-next`):

```bash
kubectl -n mcp-tunnel create secret generic tunnel-ca-next \
  --from-file=ca.crt --from-file=ca.key
```

She writes down the old name found in `certificates.caSecret`, changes that value to the new name, and runs setup at the recorded chart version and digest:

```bash
helm upgrade mcp-tunnel \
  oci://us-docker.pkg.dev/anthropic-public-registry/charts/tunnel:<chart-version>@<chart-digest> \
  -n mcp-tunnel \
  -f values.yaml \
  --set setup.force=true
```

The new certificate is now in service, and `helm rollback` won't reverse that.